**Q: One of my deals has been stuck for ages, and I suspect a partner could get it moving. A colleague said the Crossbeam Skills plugin for Claude can figure out who to ask and even write the message. Is that right?**

Your colleague is correct. The skill is `crossbeam-co-sell-copilot`, part of the Crossbeam Skills plugin in the Claude marketplace. It helps a sales rep win, unblock or break into an account by bringing in the right partner. The listing describes three jobs: finding who can help, working out the specific co-sell play, and drafting the outreach that gets the play moving.